The `timezone` key under `console` (written `console.timezone`, environment variable `CMA_CONSOLE__TIMEZONE`) sets the time zone of the daily check run by risk detection, which flags risky sessions in self-hosted Claude Managed Agents. It accepts an IANA time zone and defaults to `UTC`, so the check runs at 6:00 AM UTC unless you change it. Times in risk detection emails use the same zone.

```yaml
console:
  timezone: Asia/Tokyo
```

Apply the change after editing. On Docker Compose and Kubernetes, set the key in the settings file rather than through the variable.